# Troubleshooting: `claude plugin validate` rejects a mod that uses `$.state`

**Applies to:** Claude Code mods (plugins with JavaScript hook code) that keep session values in `$.state` and define them with the `atom` helper from `claude-code`. The examples use a mod called `hello-tabs`.

## `takes a source the scan can read`

Check how the atom is declared. This error appears when the result of an `atom` call is held with `let`, and the fix is `const`:

```javascript
// Fails validation
let count = atom({ plugin: 'hello-tabs', key: 'count' }, 0)

// Correct
const count = atom({ plugin: 'hello-tabs', key: 'count' }, 0)
```

While you are on that line, confirm that `plugin` and `key` are string literals. The validator reads both straight from your code, so write them out in the call instead of passing variables.

## `hello-tabs.count is not declared`

The module uses a `$.state` value that is missing from the type declaration file, where every value has to be listed. In `hello-tabs/types/index.d.ts`, nest the value and its type under a key that is the plugin's name:

```typescript
declare module 'claude-code' {
  interface PluginState {
    'hello-tabs': {
      tab: 'one' | 'two'
      count: number
    }
  }
}
```

The name in the error joins the plugin and the key, which tells you the entry to add.

## Check that the manifest points at the declarations

For `claude plugin validate` to compare your code with the declaration file, the manifest at `.claude-plugin/plugin.json` needs a `types` field that holds the file's path:

```json
"types": "./types/index.d.ts"
```

After making these corrections, run `claude plugin validate` again.